A grading service for programming courses wants a fresh container for each agent job. One process picks a job off the queue, then starts a container that should do that job alone. The developer's first attempt started a full polling loop inside every container, which is more than a container with an assigned job needs.

In Claude Managed Agents self-hosted sandboxes, where tools run on your own infrastructure, the SDK's `EnvironmentWorker` has a method for this case. It is `.handle_item()` in Python, `.handleItem()` in TypeScript and `.HandleItem()` in Go. The method services one work item that has already been claimed, and it does no polling. That sets it apart from `.run()`, the always-on loop.

The developer also needs no filter for item type. If the claimed item isn't a session work item, the method ignores and force-stops it by itself.